When a mobile banking prototype was shelved, site reliability engineer Noor was left with two access entries in her Claude organization. One needs inspecting and editing for a new project, and the other should be retired.

Both entries are federation rules, the workload identity federation (WIF) rules managed through the Claude API's beta endpoints. Noor addresses each rule by its ID:

```
GET  /v1/organizations/federation_rules/{federation_rule_id}
POST /v1/organizations/federation_rules/{federation_rule_id}
POST /v1/organizations/federation_rules/{federation_rule_id}/archive
```

The first request retrieves the rule, the second updates it, and the third archives it. Every one of them requires an OAuth access token with the `org:admin` scope; Admin API keys are not accepted. The token comes from `ant auth login --scope org:admin` or from a workload identity federation rule.